The Client View full example in the Zoom plugin's Meeting SDK web reference (Anthropic's knowledge-work-plugins repository) shows the startup order for the full-page Zoom meeting view. It imports `{ ZoomMtg }` from `@zoom/meetingsdk`, logs `ZoomMtg.checkSystemRequirements()`, calls `ZoomMtg.preLoadWasm()` to preload WebAssembly for faster init, and calls `ZoomMtg.prepareWebSDK()`. Next comes `ZoomMtg.init()`, and `ZoomMtg.join()` runs inside init's `success` callback.

```javascript
import { ZoomMtg } from '@zoom/meetingsdk';

console.log(ZoomMtg.checkSystemRequirements());

ZoomMtg.preLoadWasm();
ZoomMtg.prepareWebSDK();

ZoomMtg.init({
  leaveUrl: '/meeting-ended',
  success: () => {
    ZoomMtg.join({
      meetingNumber: '123456789',
      userName: 'User Name',
      signature: signature,
      userEmail: 'user@example.com',
      passWord: 'meeting-password',
    });
  },
});
```